The Docker Compose redeploy of self-hosted Claude Managed Agents replaces the upgraded stack with the old release, the one that ran before the upgrade. It has four ordered steps: clear the idle cleanup variable from the terminal, wait for idle sandboxes to save their memory store files, take the new stack down, and start the old stack.

```bash
unset CMA_SANDBOX_WORKSPACE_KEEP
# wait for idle sandboxes to save memory store files

# new Compose directory
docker compose stop sandbox
docker compose down

# old Compose directory
docker compose up --build -d
```

When the final command fails, run `docker compose logs` next.